On Claude Platform, "non-promptable" is a classification that an offering earns only when the product enforces limits itself. The product must restrict what end customers can send, restrict what they can see, or do both. Writing a system prompt contributes to this, but Anthropic doesn't accept a prompt by itself as sufficient for the classification.